# How to change the output style when Claude Code won't switch it

Claude Code has built-in output styles, such as `concise`, and custom ones. Two commands switch between them, `/output-style <style>` and `/config outputStyle=<style>`, and both store the choice in `.claude/settings.local.json`.

## 1. Check whether the session loads local settings

Setting sources determine which settings files a session reads. `local` is excluded when, for example, a CLI session starts with a `--setting-sources` value that lacks `local`, or an Agent SDK session's `settingSources` lacks `"local"`. Either command is then refused:

```text
Output styles are saved to local settings (.claude/settings.local.json), which this session doesn't load, so the style can't be changed here.
```

## 2. If `local` is excluded, pick one fix

- Add `local` to the session's setting sources, then switch the style again.
- Put the `outputStyle` key in a file that the session does load, such as `.claude/settings.json` in the project or `~/.claude/settings.json`.
- In the TypeScript Agent SDK, set `outputStyle` inside the inline `settings` object instead.

In a settings file, the key looks like this, with your style's name in place of the placeholder:

```json
{ "outputStyle": "<style>" }
```

## 3. If you are connected over Remote Control, handle custom styles separately

From the mobile app or web via Remote Control, and in messages relayed into the session, `/output-style` offers only built-in styles. To apply a custom style, write `outputStyle` into the project's `.claude/settings.local.json`. Alternatively, run `/output-style <style>` at the session's own terminal, provided the session has one.